**Q: Why would review on anthropic-sdk-typescript object to logging `constructor.name`? And what about putting `!` after a map lookup?**

Both are on the Important list in the repository's REVIEW.md. Using `constructor.name` of an SDK class in a header, log or error is reported because bundlers rename classes.

A non-null `!` (TypeScript's assertion that a value is present) on `Map.get()` is reported when it appears in `src/` or `packages/*/src/`. The instruction there is to handle the missing key instead of asserting it away.